**No option to create or upload a skill in Claude Team or Enterprise**

When the option to create or upload a skill is absent, the skills that your owner provisioned for the organization remain yours to enable and use. Building your own, to teach Claude a specific workflow, means asking the organization owner. Two controls can be responsible. On Enterprise plans with custom roles, your role may lack the Create skills capability. On either plan, the owner may have switched off User-created skills.